**A teammate says she can't put our `cost_code` tag on a chat. What should I check?**

Look at the tag's `allow_on_chats_and_sessions` field. Members can add a tag to chats and sessions if that field is `true` for the tag in List Project Tag Keys. The SDKs name it `allowOnChatsAndSessions` in Java and PHP and `AllowOnChatsAndSessions` in C# and Go.

Check which credential you use for the lookup: List Project Tag Keys takes an Enterprise Admin API key with the `read:project_tags` scope.

To see those chat and session tags in reports from the Claude usage and cost analytics API (beta, header `analytics-usage-cost-2026-08-24`), group or filter with `claude_apps` in place of `claude_project`, for example `group_by[]=tags.claude_apps[cost_code]`.